**What's the issuer URL in Claude-issued auth for?**

It's how a connected service verifies a sign-in that comes from Claude. Claude-issued auth, in beta, is one of two identity sources for Enterprise-managed auth, which lets admins on Team and Enterprise plans authorize connectors centrally. When a member uses the connector, Claude sends it a signed assertion under an issuer URL that is unique to your organization. The service uses that URL to confirm that Claude signed the sign-in for a current member of your organization. For this check to work, the service has to list your URL as a trusted issuer.